Claude for Government is a platform that delivers Claude's coding and agentic work capabilities through a FedRAMP High authorized environment. Anthropic says that agencies using it get capabilities comparable to those available to its commercial customers, without compromising compliance requirements. Anthropic also states that new capabilities generally arrive on the commercial release cadence.